An extraction pipeline might set `output_config.format` on each turn, another app might rely on `stop_sequences`, and a third might send a `tool_choice` of type `tool` or `any`. Each of the three has to leave that setting off the one call that asks the Claude API to summarize the history, or the call is rejected. The call in question is the on-demand compaction request, available under the beta `compact-2026-09-04` and identified by its `compaction` field.